**The structure of a Claude Enterprise audit log entry**

Each entry in a Claude Enterprise audit log describes one event in nine columns.

| Column | Type | Meaning |
|---|---|---|
| `created_at` | datetime | When the log was written |
| `actor_info` | dict[str, Any] | The actor, if available |
| `event` | AuditEventType | The type of event |
| `event_info` | dict[str, Any] | Other information relevant to that event type |
| `entity_info` | dict[str, Any] | The entity affected, if relevant |
| `ip_address` | str or None | IP address, if available |
| `device_id` | str or None | Device ID, if available |
| `user_agent` | str or None | User Agent header, if available |
| `client_platform` | str or None | Mobile platform, if available |

The last two columns describe the client in different ways. `user_agent` details the program used to execute the event, while `client_platform` corresponds to mobile platforms and names either iOS or Android.

An *entity* is the thing an event affects. Entity info has four fields: `type` (an AuditEntityType), `uuid` (a string), `name` (a string or None, given when available) and `metadata` (a dict or None, given when available). The contents of `metadata` depend on the type:

- `account`, a user account: `email_address`
- `invite`, an invite to join a team or organization: `role`
- `chat_project`, a project made up of chats: `is_private`
- `chat_project_document`, a document in a project's knowledge base: `project_uuid`
- `chat_conversation`, a chat with Claude, standalone or in a project: `project_uuid`, if it belongs to one
- `file`, a file uploaded to Claude: no metadata
- `sso_connection`: `connection_type`, `state` and `domains`